A reduction in federal tax of up to 20% is attributed to the Section 199A deduction for qualified business income (QBI), and a significant reduction in the self-employment tax base is attributed to retirement contributions through a SEP-IRA or Solo 401k. Both claims are made in the calculation-assumptions reference of tax-season-organizer, a skill in Anthropic's small-business plugin. The skill's quarterly tax estimate accounts for neither item and leaves them for the accountant to apply.